SEP-1036 is a Standards Track proposal for the Model Context Protocol (MCP), titled "URL Mode Elicitation for secure out-of-band interactions". Nate Barbettini and Wils Dawson are its authors, and its creation date is 2025-07-22. The proposal has reached Final status and now serves as a historical record of the design as it was accepted. Protocol changes made after finalization do not appear in it, so anyone implementing URL mode elicitation should take the authoritative requirements from the current MCP specification and its changelog.